# CI gates in the MCP Inspector CLI

A gate is a flag that turns one of the MCP Inspector CLI's checks into a non-zero exit. Each gate has its own exit code, so a job testing a Model Context Protocol server can tell the failures apart. In the commands below, `<server>` stands for the target: a stdio command, a URL with its `--transport`, or `--config` with `--server`.

```bash
mcp-inspector --cli <server> --method tools/list --strict > /dev/null
mcp-inspector --cli <server> --method skills/list --verify --require-digests
mcp-inspector --cli <server> --method tools/call --tool-name get_weather --load --load-requests 200 --load-max-p99 500
```

**Tool schemas.** With `tools/list`, `--strict` exits `6` when any tool-schema portability problem is error-severity, and it reports the path, issue and suggested fix on stderr. Omitting it reduces the report to a one-line count. JSON output (`--format json`) carries the findings as `schemaFindings`.

**Skills.** With `skills/list` or `skills/get`, `--verify` runs the SEP-2640 conformance, digest and frontmatter checks and writes one JSON report per skill on stdout. Exit `7` means a violation. Exit `8` means the read bounds, set by `--skill-catalog-max-skills` and `--skill-catalog-max-bytes`, stopped the run before every skill was checked. Exit `13` means `skills/list` returned nothing to check. A skill that advertises no digests is normally reported as unverifiable with exit `0`, and adding `--require-digests` to `--verify` changes that exit to `9`.

**Load.** `--load` calls the server repeatedly and concurrently and summarizes latency and error rate. The limits are `--load-max-error-rate`, `--load-max-p50`, `--load-max-p95`, `--load-max-p99` and `--load-min-throughput`. A run that breaches one prints its summary and then exits `10`. `--load-baseline` with `--load-max-regression` gives the same result for a run that is worse than a saved one.